The `otelHeadersHelper` script, which generates Claude Code's OpenTelemetry export headers for the `http/protobuf` and `http/json` protocols, must output valid JSON with string key-value pairs representing HTTP headers. If it fails or prints output that doesn't meet those requirements, your telemetry backend receives nothing from the session until the helper works again. The `otelHeadersHelper failed` warning is where to start finding and fixing the cause.

```bash
#!/bin/bash
echo "{\"Authorization\": \"Bearer $(get-token.sh)\", \"X-API-Key\": \"$(get-api-key.sh)\"}"
```